**Q: Our AI pilot is running, and I'm wondering what to ask users and when to pull together validation paperwork. Any advice from Anthropic's life sciences guide?**

For Days 31–60, the "Prove" phase of its 90-day pilot roadmap, Anthropic's Enterprise AI Transformation Guide for Life Sciences advises holding structured feedback sessions. They should capture three things: what users route around, what surprises them, and what they would protect if the tool disappeared tomorrow. On paperwork, the guide says to build the validation record as you go. That record consists of audit trails, review evidence and change documentation, collected while the pilot runs rather than reconstructed later.